Staff at an architecture studio ask Claude for long material schedules, and the tool's author wants a "took too long" message that differs from "couldn't connect." The first case is a client timeout, meaning the Claude API SDK stopped waiting. Whether it can be caught separately depends on the language.

Ruby and Rust single it out. Ruby raises `APITimeoutError`, which should be rescued before `APIConnectionError`, since that class covers client timeouts as well. Rust returns `CallError::Timeout(error)` for a call, or `StreamError::Timeout(error)` once a stream has started.

Java, PHP, and Go group it with connection failures. In Java both arrive as `AnthropicIoException`. In PHP, `APIConnectionException` covers a client timeout and a connection failure before a response arrives. In Go, both are a non-`nil` `err` that isn't a `*anthropic.Error`. In those three languages, the studio's handler gets both cases in one branch and can word its message to suit either.